The Moda plugin, according to its listing in the Claude marketplace, gives Claude "a real design canvas" for three kinds of work: presentations, sales collateral, and marketing assets. The listing describes the output as on-brand designs whose text and layers are fully editable. It sets this apart from two other forms of output, saying the work is "not flat images or HTML."